8,192 characters is the most text a Slack workspace's Claude Tag instructions can contain when set through Terraform. White space at the start and end of the text is trimmed before the characters are counted, so it does not use up the limit. Blank text has the same effect as null: the instructions are cleared. The limit applies to `instructions` in the `settings` of the Anthropic Terraform provider's `anthropic_beta_claude_tag_slack_workspace` resource.

```terraform
resource "anthropic_beta_claude_tag_slack_workspace" "example_beta_claude_tag_slack_workspace" {
  id = "slws_01Hq8TzW5mKc2YbX7vNd4RfJ"
  settings = {
    enabled      = true
    instructions = "Keep replies short."
  }
}
```